**`workspace_created_incomplete`** is a code that the Claude Admin API can return from a Create Workspace request that includes a customer-owned Amazon S3 bucket for Enterprise Frontier Safeguards (EFS, in beta). It means the workspace exists, so don't send the request again. This differs from codes such as `grant_required` or `authorization_check_unavailable`, which mean that no workspace was created.